**Self-test: risk detection on self-hosted Managed Agents**

Risk detection reviews agent sessions on a self-hosted Claude Managed Agents server in runs called checks. Decide whether each statement is true before reading the answer.

**1. "Last check couldn't start" is what the page always shows when the server's setup blocks a check.**
False. That message does mean the setup stopped the check, for example because `inference.provider` is `gateway`, and the server log has the reason. However, the page shows **Failed** instead if an earlier check completed.

**2. The first response to "Failed" or "Last check didn't finish" is a retry.**
True. Click **Run check** or wait for the next check. After a second failure, search the server log for `call failed` and read `status`, which is the inference provider's answer. Verify that the server's inference credential can call `claude-haiku-5-5` and that you meet the provider's requirements.

**3. The daily spend limit resets at local midnight.**
False. The reset is at 12:00 AM UTC. Until then, the page shows "Risk detection limit reached" and can also show **Couldn't check any sessions**. After the reset, click **Run check** or let the daily check run. An administrator can stay under the limit by selecting fewer agents.

**4. Configuring `mail` sends emails about sessions that daily checks found before the settings existed.**
False. Risk detection never emails about sessions that a daily check found while the server had no `mail` settings.

**5. A dismissed session can still appear in an email.**
True, but only if a later review flags the session again.